**Q: Just confirming: when an inference hook file check rejects an upload in Claude Enterprise, the file isn't kept and Claude never receives it?**

That's correct. According to Anthropic, a file denied by a file check isn't stored or passed to Claude. Inference hooks connect Claude to the data security tools your organization already uses, and you set the allow or deny rules in those tools. They can decide based on a file's Microsoft Purview sensitivity label or its content when someone attaches it in a chat or project. File checks were in beta as of December 9, 2026, and they don't cover every file or every Claude surface.